**Q: I'm new to running self-hosted Claude Managed Agents on Docker Compose. For a rollback I put `CMA_SANDBOX_WORKSPACE_KEEP=0` in `.env`. How do I undo that?**

That line turns off idle cleanup, which deletes the `/workspace` files of long-idle sessions. Leave it at `0` while you run 0.17.x or earlier, or until your usual idle limit has passed since a database restore.

Once neither applies, copy the files that you want to keep and edit the running release's `.env`. If `CMA_SANDBOX_WORKSPACE_KEEP` had a value before, set it to the one that you wrote down. If you added the line for the rollback, delete it; the default limit is 7 days.

Wait until no session is running, then apply the change in that release's Compose directory:

```bash
docker compose up --build -d
```